**I believed deleting a redirect URI never needed domain proof. Does that still hold for a Sign in with Claude app while Anthropic has it under review?**

No, that holds only outside a review. Once a review of your Sign in with Claude app (currently in beta) is underway, every redirect URI change requires the homepage to be on a proven domain, one verified with a DNS TXT record. Removing or reordering URIs counts as a change.

Additions carry a second condition: a new URI must itself be on a proven domain unless it's local, meaning `localhost`, `127.0.0.1`, or `[::1]`. The URIs that you registered earlier are unaffected and need no proof, even if they sit on a domain you never verified.